**Q: So was the payoff of LG CNS's Claude Code migration basically speed?**

Hyosup Bae, Director and Head of Build Center at LG CNS, framed it differently: "The ROI is not simply that we did it faster. The ROI is that we made a previously difficult-to-start project possible."

He was speaking about the rebuild of a Korean construction company's 20-year-old project management system. That project did finish in seven months at roughly 50% of a conventional rebuild's cost, but Anthropic's case study notes that without a different approach it was not going to start. The case study says that with Claude, LG CNS made a new category of project viable: modernizations that customers had deferred for years because of cost, risk and specialist shortages.